**How to prepare a spreadsheet of sites for a Managed Agents domain list**

Suppose a colleague sends a column of sites that an agent should be limited to. In Claude Managed Agents that column becomes `allowed_domains` on the `web_search` or `web_fetch` entry of the agent toolset. The rules below hold equally for `blocked_domains`.

1. **Reduce each row to a hostname.** A valid item is a registrable domain name or a subdomain of one, made of ASCII letters, digits, hyphens, underscores and dots. A single trailing `/` can stay, because it is ignored. Strip whitespace and any credentials.
2. **Convert international names.** Non-ASCII characters are not accepted, so write an internationalized domain name in its Punycode form, which uses `xn--`.
3. **Replace addresses with names.** No IP address passes, be it IPv4, IPv6, bracketed or numeric shorthand like `127.1`.
4. **Expand rows that are too short.** `com`, `co.uk` and `gov.uk` are bare suffixes, and `intranet` is a single label. Each needs a full domain such as `example.co.uk`.
5. **Delete local names.** Remove `localhost` and anything ending in `.localhost`, `.local`, `.internal`, `.localdomain` or `.invalid`. Also check for labels with a leading or trailing hyphen, which are refused.
6. **Remove repeats.** A domain may occur once per list. `www.example.com` and `example.com` are distinct for this purpose.
7. **Count.** The list needs 1 to 64 domains, none longer than 255 characters.

If no rows survive, do not send `[]`. The API answers with a 400 `invalid_request_error` that includes `allowed_domains: Empty list of domains is ambiguous. Provide at least one domain or null.` Omitting the field or sending `null` is accepted, but it means the entry applies no domain restriction.